The prefix `anthropic:unknown` signals a mismatch in reports from Claude Platform's Usage and Cost Analytics API, a beta feature that uses the header `analytics-usage-cost-2026-08-24`. It shows up at the start of a value in `tags.claude_apps`, which holds chat and session tags. Its meaning is specific: a member's Claude app did send a value for the tag, and that value matches none of the tag's values. This case is separate from `null`, which appears when a row has no value for the tag.